**Parallel search first, then analysis, then the report**

A final PDF report comes last in this design, written by a Report Writer subagent. Before that step, a Data Analyst subagent has extracted metrics and generated charts. Earlier still, Researcher subagents ran in parallel to search the web, after the original request had been split into between 2 and 4 subtopics. The splitting and all the spawning of these helper agents are done by the Lead Agent of the Multi-Agent Research System, the Python `research-agent` demo for the Claude Agent SDK in `anthropics/claude-agent-sdk-demos`.